**How to build a documents-by-prompts grid for the Message Batches API (Python)**

Suppose you have several equipment manuals as PDF links and the same few questions for each. The Message Batches API can take every combination in a single request. It works asynchronously, so Claude's results are collected after processing ends.

**1. Encode each PDF once.** Download the bytes with `httpx2`, encode them to base64, and keep the string. Do this in the outer loop, because one string can serve any number of entries with different prompts.

**2. Write one entry per pair.** An entry is a dictionary with two top-level keys. `custom_id` labels the request, and `params` nests `model`, `max_tokens` and `messages`.

```python
import base64
import anthropic
import httpx2

def submit_grid(urls, prompts):
    requests = []
    for i, pdf_url in enumerate(urls):
        pdf_data = base64.standard_b64encode(
            httpx2.get(pdf_url, follow_redirects=True).content
        ).decode("utf-8")
        for j, prompt in enumerate(prompts):
            requests.append({
                "custom_id": f"doc-{i}-prompt-{j}",
                "params": {
                    "model": "claude-opus-5-6",
                    "max_tokens": 1024,
                    "messages": [{"role": "user", "content": [
                        {"type": "document", "source": {
                            "type": "base64",
                            "media_type": "application/pdf",
                            "data": pdf_data}},
                        {"type": "text", "text": prompt},
                    ]}],
                },
            })
    client = anthropic.Anthropic()
    return client.messages.batches.create(requests=requests)
```

**3. Count the work.** Four manuals and three prompts mean four downloads, four encodings and twelve entries, all sent through one call in the Anthropic Python SDK.

**4. Come back for the output.** The function returns the batch, and the twelve answers are retrieved later, once the batch has finished processing.